**Q: I disabled Shortened session length in our Claude org, but people are still being asked to log in again. Is it broken?**

That is expected. Selecting "Disable" next to Shortened session length turns off the maximum session length, but it doesn't remove the expiration from sessions that already exist. Those active sessions continue to expire at their scheduled time. New sessions return to the default behavior, in which a session remains active as long as the user stays active. One exception concerns users who also belong to another organization with a session limit, since a single session is shared across a user's organizations and the most restrictive setting applies. Disabling works this way for Enterprise organizations and Console accounts.